Someone who wants to add skills, agents, hooks, MCP servers, or LSP configurations to Claude Code as a reusable package is looking for a plugin. People who work in the Claude Desktop app and would rather not open a terminal can install plugins from inside the app, using the Code tab in a local session or an SSH session. The exception is a WSL session, where plugins aren't available.